**Once a chat continues in a cloud session, Get chat messages gives me everything that happened there, right?**

It doesn't. When a Claude Enterprise chat continues in a session in the cloud, the Compliance API leaves some things out, including these two.

Files that Claude doesn't give the user stay in the session. An intermediate file written by a script is a typical case. Such files appear in neither the `files` array nor the `generated_files` array of a message, and no endpoint downloads them.

Network connections aren't listed either. No endpoint reports the connections that the session attempts. You can see network activity only through the tool calls and results that the endpoints return; in a message's `content`, these are the `tool_use` and `tool_result` blocks.